# How to add client-side fallback with the Claude Python SDK

Client-side fallback, a beta feature, makes the SDK retry a refused request on other models that you name. Setup takes three steps in Python.

1. Import `Anthropic` and `BetaRefusalFallbackMiddleware` from `anthropic`.
2. Build the client with the middleware, passing it the list of fallback models.
3. Send requests through a beta Messages method, because those are the calls the middleware handles.

```python
from anthropic import Anthropic, BetaRefusalFallbackMiddleware

client = Anthropic(
    middleware=[
        BetaRefusalFallbackMiddleware([{"model": "claude-opus-4-8"}]),
    ],
)

response = client.beta.messages.create(
    model="claude-opus-5-5",
    max_tokens=1024,
    messages=[{"role": "user", "content": "How do I prevent buffer overflows in C?"}],
)
print("Served by", response.model)
```

Here `claude-opus-5-5` gets the request first, and `claude-opus-4-8` is the only fallback. The call itself looks like any other. Afterward, `response.model` tells you which of the two answered, and `fallback` blocks in the response show where a handover took place.

You don't need extra code for fallback credit. The middleware redeems it on your behalf, so retrying a cached conversation doesn't bill a second cache write.

Before adopting the feature, confirm that your model is supported. The supported models are `claude-fable-5-2`, `claude-mythos-5-2`, `claude-fable-5-1`, `claude-mythos-5-1`, `claude-fable-5`, `claude-mythos-5`, `claude-opus-5-6`, `claude-opus-5-5`, `claude-opus-5`, `claude-sonnet-5-6`, `claude-sonnet-5-5`, and `claude-haiku-5-5`.